**The Claude API stops me from locking us out with a bad IP allowlist, right?**

**Answer:** Only partly. While the allowlist is enforced, the beta Replace IP Allowlist endpoint (`POST /v1/organizations/ip_allowlist`) applies two checks. An empty list is rejected with 400 `ip_allowlist_cannot_remove_last_range`; add a range, or turn enforcement off first. A list that omits the address your request comes from is rejected with 400 `ip_allowlist_would_lock_out`.

The caller's address is the only one checked. If you run the replace from your laptop and forget the range your production servers use, the request passes these checks and can shut those servers out. Confirm that every system's range is in `ip_ranges` before you send it.